**Q: Do streaming and non-streaming Claude requests need different parameter structs in Go? I'd like one builder function for both.**

One builder works. In the Anthropic Go SDK, both calls accept an `anthropic.MessageNewParams` value, and both take a context first, since the SDK uses context-based cancellation. They differ in what comes back:

```go
params := anthropic.MessageNewParams{
	Model:     anthropic.ModelClaudeOpus5_6,
	MaxTokens: 1024,
	Messages: []anthropic.MessageParam{
		anthropic.NewUserMessage(anthropic.NewTextBlock("Name three sorting algorithms.")),
	},
}

message, err := client.Messages.New(context.TODO(), params)

stream := client.Messages.NewStreaming(context.TODO(), params)
```

`client.Messages.New` gives two values, a message and an error. `client.Messages.NewStreaming` gives only a stream, so there is no `err` to check at the call. Iterate with `stream.Next()`, then read any failure from `stream.Err()`.